While testing a coding agent that converts a logistics company's shipment spreadsheets into a new format, a developer notices small Python scripts appearing in the working directory that nobody asked for. She wonders whether the agent is malfunctioning and considers forbidding new files altogether.

This is a known behavior of current Claude models, such as Claude 4.6 and later. They sometimes create new files for testing and iteration, particularly when working with code. Claude treats these files, especially Python scripts, as a "temporary scratchpad" before it saves its final output.

An outright ban could cost her quality, because temporary files can improve outcomes, particularly in agentic coding use cases like this one. If the leftovers are what bother her, she can let Claude keep its scratchpad and instruct it in the prompt to remove temporary files when the task ends.